# Team memo: revisit the cache setting when moving from Claude Opus 5 to Claude Opus 5.5

Our triage agent uses the Claude API's 1-hour prompt cache. Here is why we picked it and what changes with the upgrade.

**The old reasoning.** The alternative was keep-alive requests, which are `max_tokens: 1` calls that refresh the 5-minute cache while a session is idle. Anthropic's measurements found no measurable difference on Claude Opus 5 with 5% or 10% of turns paused. Claude Sonnet 5 saved 7.7% at 5% and about nothing at 10%. On both, keep-alives cost more once every turn followed a pause of 6 minutes or more. The 1-hour duration remains the setting for those two models.

**The new numbers.** Claude Opus 5.5 lists at $4 USD input, $5 for a 5-minute write, $8 for a 1-hour write, $0.20 for a cache read, and $20 output, all per million tokens. On it, keep-alives came in 8% to 18% below the 1-hour setting with 5% and 10% of turns paused: 8% to 13% at the default effort, `medium`, and 10% to 18% at `high`. With a pause before every turn they lost, by 4% to 6% at 6 minutes, 9% to 10% at 20 minutes, and 56% to 58% at 45 minutes.

**A variant without output.** On October 20, 2026, a `max_tokens: 0` request was tested on Claude Opus 5.5, Claude Fable 5.1, Claude Sonnet 5.5, and Claude Haiku 5.5 with a 10,000-token system prompt. Sent 4 minutes after the write, it returned nothing, read the whole entry, wrote nothing, and kept the entry readable at 8 minutes. Without it, all 12 trials rewrote the prefix.

**Action.** Count how many of our turns follow a long pause, then decide.